**The six permission modes of Claude Code**

A permission mode decides how Claude Code approves the tool calls that Claude makes, such as editing a file or running a shell command. There are six modes: `default`, `acceptEdits`, `plan`, `auto`, `dontAsk`, and `bypassPermissions`. To change the mode that new sessions start in, set `defaultMode` in a Claude Code settings file. This passage describes the first four.

The `default` mode shows a prompt before most edits, shell commands, and network requests. Its name on screen differs from its identifier: the CLI, the desktop app, and the VS Code and JetBrains extensions all label it Manual. Claude Code also accepts `manual` as an alias, so `manual` and `default` refer to the same mode.

The `acceptEdits` mode removes the prompts for file work. File edits are accepted automatically, and so are common filesystem commands such as `mkdir`, `touch`, `mv`, and `cp`. This acceptance covers paths in the working directory or in `additionalDirectories`.

The `plan` mode is for exploring. Claude reads files and runs shell commands to look around, to the extent that the session allows. The CLI and the VS Code extension label it Plan.

The `auto` mode runs without routine prompts and puts an automated check in their place. Before actions such as shell commands and network requests run, a classifier working in the background checks that they align with what you asked for.